**Two layers of failure when reading Claude batch results in Go**

Reading the output of a Message Batches API job with the Go SDK can go wrong at two levels, and each level reports in its own place.

| | The stream failed | One request failed |
|---|---|---|
| Scope | reading from `ResultsStreaming` | a single request in the batch |
| Where it shows | `stream.Err()` after the loop | an `anthropic.MessageBatchErroredResult` item |
| Detail | the returned `err` | `r.Error.Error.Type`, `r.Error.Error.Message` |

```go
stream := client.Messages.Batches.ResultsStreaming(ctx, batch.ID, anthropic.MessageBatchResultsParams{})
defer stream.Close()
for stream.Next() {
    result := stream.Current()
    if r, ok := result.Result.AsAny().(anthropic.MessageBatchErroredResult); ok {
        fmt.Printf("[%s] %s: %s\n", result.CustomID, r.Error.Error.Type, r.Error.Error.Message)
    }
}
if err := stream.Err(); err != nil {
    log.Fatal(err)
}
```

Checking one layer does not cover the other. A nil `stream.Err()` does not mean that every request succeeded, and a loop that saw no errored items still needs the final check.

Errored items are also not the only unsuccessful ones. A batch that has ended may include `anthropic.MessageBatchCanceledResult` and `anthropic.MessageBatchExpiredResult` items alongside `anthropic.MessageBatchSucceededResult`. Expired requests are resubmitted. An errored request of type `"invalid_request_error"` needs correcting before it is sent again.

Any repair depends on knowing which request is meant. Each item has a `CustomID`, the label given to the request at submission, beside its `Result`. Since results arrive in any order, the seventh item read is not necessarily the seventh request sent, and the log line above therefore leads with `result.CustomID`.